**Q: We have real customers on our Claude connector, and I'm nervous about shipping a half-tested file upload tool. Will they see it the moment I deploy? Can I keep it to my own team for a bit?**

By default they can see it: a new tool is available to everyone who uses your connector once you deploy it. To test a file transfer tool privately, have your MCP server include it in `tools/list` responses only for your test accounts. Also set `cacheScope` to `"private"` in all your `tools/list` responses, including those sent to accounts that don't get the new tool.

Add each test account on your server before it connects, because Claude can keep an account's `tools/list` response for up to about six hours. File transfers rely on the experimental MCP extension `io.modelcontextprotocol/files`.